Unbilled does not mean free when earlier reasoning is discarded. Claude Fable 5.1, like other models with preserved thinking, works out again whatever reasoning has become unreadable to it, which can push output tokens up. The Claude API charges nothing for the mismatched `thinking` blocks it removes after an edit to already-sent content, so the expense comes from the repeated reasoning. This is the cost of the opt-in `drop_block` behavior.